**Colored lights for each chapter of an audiobook script**

A publisher adapts novels into audio scripts, with a dynamic workflow run per chapter in one session on Claude Managed Agents. The producer wants a board with a light for every chapter: amber while it is held for lack of funds, green once it moves again. Watching only the session as a whole gives a single light.

Run-level events supply the detail. When the session reaches its budget, the spending cap set when it was created, each run that the budget pauses gets `workflow_run.status_idle`. When that run resumes, it gets `workflow_run.status_running`. The board turns amber on the first and green on the second.

Resuming takes an update to the session's budget, either to a value above the consumed list cost or to `"budget": null`. A `user.interrupt` at the cap ends no run.